A reviewing agent that needs a capability of your own, say running tests for one file path, has to be told the capability's name, purpose and arguments. In Claude Managed Agents with the Python SDK, that declaration is a `custom` entry in the agent's `tools`. Below, `test_path` is a required string. Note where the permission policy lives: directly on the entry, whereas the built-in toolset uses `default_config` for it. Under `auto`, calls may pause, and answering `allow` to every paused call is never appropriate.

```python
run_tests_tool = {
    "type": "custom",
    "name": "run_tests",
    "description": "Run the test suite",
    "input_schema": {
        "type": "object",
        "properties": {"test_path": {"type": "string", "description": "Path to test file"}},
        "required": ["test_path"],
    },
    "permission_policy": {"type": "auto"},
}

agent = client.beta.agents.create(
    name="Code Reviewer", model="claude-opus-5-6", tools=[run_tests_tool]
)
```